**`call_tool` in the Ruby MCP client**

`@mcp_client.call_tool` executes a tool on the connected server in the Ruby Model Context Protocol (MCP) tutorial client, taking the name and input from Claude's tool-use block. Both useful values sit under the `"result"` key of what it returns: `result.dig("result", "content")` gives the tool's output, and `result.dig("result", "isError")` gives the error flag.

```ruby
result = @mcp_client.call_tool(name: tool_use.name, arguments: tool_use.input)
is_error = result.dig("result", "isError") == true
tool_result_content = result.dig("result", "content")
```